**Does the system prompt need instructions from the API about waiting?**

A developer adopting async tools doesn't author or parse any of the text that the Claude API adds, whether it goes into running and late results or into the system prompt. The system prompt addition is a short paragraph that might appear, and it isn't guaranteed. It uses a portion of the context window while staying out of the input token count. The condition for it is having the wait tool (`wait_20261101`) in `tools`.